**Side effects of a first profile carrying `organizationAnnouncement`**

`organizationAnnouncement`, the Claude Desktop key for an organization announcement, came with a warning in the v5.1231.0 (2026-11-10) release notes. Like any device profile, a profile with this key blocked WSL (Windows Subsystem for Linux) sessions if it was the computer's first one. On computers where settings had been made in Setup, that first profile also cut off network access for Code's shell commands on macOS and Linux. The network block lasted until `coworkEgressAllowedHosts` was set in Setup.